**Connect workload** is the button on the Claude Console's Workload identity page (`platform.claude.com/keys/workload-identity`) that begins federation setup. For a workload with a SPIFFE identity, including one issued by SPIRE, click it and choose **Custom OIDC**. The wizard then registers the federation issuer, creates a service account and creates a federation rule. Anthropic's Admin API takes the same values, so the issuer and rule settings do not change between the Console and the API.